# Decision guide: reducing Claude-related email in an Enterprise organization

Several kinds of email reach members of a Claude Enterprise organization, and the **Email updates from Anthropic** setting governs one of them. Match the request to the right remedy.

**"Stop the feature news, tips, and offers for our members."** Turn off Email updates from Anthropic. The setting, which is on by default, controls the emails that Anthropic sends to help members get more from Claude, including new features, tips, and occasional offers. Weigh one consequence first: while it is off, a member who wants these emails cannot restart them on their own.

**"Stop them for one team or a few people."** The setting can't do this, because it applies to the whole organization. Each person who wants out can use the unsubscribe link in any marketing email, at any time.

**"Stop the emails about shared projects and artifact comments."** These are product notifications, which are separate from Anthropic email updates and continue when the setting is off. The category includes invitations to join the organization, a colleague sharing a project, comments on an artifact, seat updates, and answers to requests a member made. To ask about turning off some product notifications, contact the support team.

**"Will people lose sign-in links or billing emails if we turn it off?"** They won't. Transactional notices, such as account, security, billing, and legal emails and sign-in links, keep arriving when the setting is off.